A developer who wants `list_whiteboards` and `get_a_whiteboard` to run on Zoom's Whiteboard MCP (Model Context Protocol) server needs an authentication method known to work for them. The Zoom plugin's `zoom-mcp/whiteboard` skill, published in anthropics/knowledge-work-plugins, reports one method as verified for this pair of tools. According to the skill, that method is user OAuth, with the token granted Whiteboard scopes.